The build for version two of Hannah's budgeting app is ready, but everything around it is not. She has no summary of what changed, the store description still describes the old features, and she has not worked out which screenshots are now out of date.

The app-release-prep skill in the AppScreens plugin for Claude handles this surrounding work. It prepares an App Store or Google Play release around the build. Three of its tasks match Hannah's gaps: it writes a release brief, it writes the listing copy, and it plans the screenshot changes. A further step has a condition attached. With AppScreens connected, the skill can preview the listing text and apply it. The plugin's connector, named Appscreens, connects to api.appscreens.com, so Hannah would want that connection in place if she intends to go from drafted copy to applied text.